**Forum answer: "My app is in Ruby. Why does everyone tell me to install the `ant` CLI for Claude Managed Agents?"**

Because `ant`, the Anthropic CLI, touches a Ruby Managed Agents project in two unrelated places, and advice about one is easy to confuse with the other.

The first place is provisioning. Managed Agents work splits into a control plane, which is creating and updating agents and environments, and a data plane, which is running sessions against an agent ID that you stored. The recommended arrangement hands the control plane to the CLI: you keep agent and environment definitions as version-controlled files and sync them with `ant apply`. Your Ruby code keeps the data plane and calls `client.beta.sessions.create` with the stored ID. You can still create agents and environments from Ruby, and that route is meant for situations where you must provision programmatically.

The second place is sign-in. `ant auth login` creates a profile, and the Ruby client can use it:

```ruby
require "anthropic"
client = Anthropic::Client.new
```

With no arguments, the client resolves credentials from the environment. The profile is one of three accepted sources; the environment variables `ANTHROPIC_API_KEY` and `ANTHROPIC_AUTH_TOKEN` are the other two.

One caution applies to the profile specifically. Through at least version 2.22.0 of the `anthropic` gem, the Ruby client never renews an `ant auth login` sign-in. Check which gem version you have and keep that limit in mind before you leave a long-running Ruby process depending on the profile.

The two uses are separate decisions. You can sync definitions with `ant apply` and still have the Ruby process read `ANTHROPIC_API_KEY`.